**Case notes: bringing up risk detection on servers that use neither Kubernetes nor Docker Compose**

A team runs self-hosted Claude Managed Agents servers behind a proxy and runs `cma-server migrate` by hand. Risk detection, the feature that checks agent sessions and flags risky ones, did not appear in their console. Four separate causes turned up in turn.

**The release and the setting.** Their servers ran a release without risk detection, so they upgraded to one that includes it. Their settings file also had `risk_detection.serve` set to `false`. They removed that entry and applied the change.

**Missing tables.** The next startup log contained `the database has not applied`, which calls for running the migration again. For a deployment like theirs, the fix is this command followed by a restart of the servers:

```
cma-server migrate
```

**Missing privileges.** After the restart, the log said `lacks privileges`. That text, like `could not be checked`, means the servers' database role needs privileges on the new tables. The team set `CMA_STORE__MIGRATE_GRANT_TO` to the servers' role, ran `cma-server migrate` as the role that owns the tables, and restarted the servers again. Two roles matter in this step: the variable names the role that receives privileges, and the owner of the tables runs the command.

**The proxy.** With a clean startup log, the console still showed nothing. Their proxy was not forwarding `/cma-server/console/features` with the caller's `Authorization` header. Every proxy in front of the server has to pass that path and that header, and once theirs did, risk detection appeared.